**Can my customer keep the safety data in their own storage with Enterprise Frontier Safeguards?**

I run a product on top of Claude Platform, and one of my customers asked whether their Enterprise Frontier Safeguards (EFS) data can land in storage they own. Is that possible, and do they also have to bring an encryption key?

**Answer:** Yes, it's possible. Under Enterprise Frontier Safeguards, a customer of your platform can hold their own bucket, and that bucket can be in either Amazon S3 or Google Cloud Storage. They don't have to bring a key. A customer-held key is an optional addition, so they can hold the bucket with or without one.